Matching a user's `sub` claim to the ID of their sign-in connection, the lasting app-to-account link in Sign in with Claude (beta), is possible for sign-ins up to 28 days old. An Admin opens the app from the Claude Console's OAuth apps page and reads **Identity**, which holds the ID token's `sub` when the `openid` scope was used, and **Connection ID**, present when the sign-in has a connection. Both appear on the **User events** tab.